A container port operator runs several Slack workspaces under one Enterprise Grid. Its change-management form asks the developer to mark three planned actions as "destroys Claude conversation history" or "does not", and all three sound alike.

For Claude Tag session transcripts, which Claude Enterprise organizations read through the Compliance API remote session endpoints, the answers differ:

* Removing the organization-wide installation from the Enterprise Grid does not delete the transcripts.
* Disconnecting the Enterprise Grid deletes them.
* Uninstalling the Slack app from a workspace deletes them.

The transcripts have no default retention period, so age alone is not the risk here; the last two actions are. A deleted session disappears from the remote session endpoints and cannot be recovered through the Compliance API. The form should require an export of any transcript worth keeping before a disconnect or a workspace uninstall.